An open connection, a connection pooler's for instance, can block a rename while you put a restored backup in place for self-hosted Claude Managed Agents on Kubernetes. Look up those connections in `pg_stat_activity`, close them, and repeat whichever statement failed. The two statements move the current `<database>` aside and give its name to the copy loaded from backup. A database administrator runs them while connected to `postgres`:

```sql
ALTER DATABASE <database> RENAME TO <database>_upgraded;
ALTER DATABASE <database>_restored RENAME TO <database>;
```